# Moving to customers' own tokens for a sandboxed agent

Suppose your product has used Linked billing (beta, Claude API) with only the operator service account's credential, billing each customer's Claude organization from your back end. Now you are adding an agent that runs in a sandbox, so you want it to use each customer's own access token. Such a token can bill only that customer and expires within 1 hour, and a refresh token obtains new ones without asking the customer.

**Collect refresh tokens from customers who are already linked.**

1. Turn on **Offline access** on the app's **Permissions** tab.
2. Have each customer approve again, requesting `billing:attribution offline_access`.
3. Take the new connection ID from the code exchange and replace the one you stored.

"Approve again" has a precise meaning: the same approval as the first link, with the existing user profile and no unlinking beforehand. It differs from "link again", which is a separate procedure for linking a customer again that covers each case.

**Expect a short gap after step 1.** `auth.claude.com` answers `invalid_scope` to a pushed authorization request for a scope that the app lacks. It gives the same answer in the few minutes after a scope change, before the change reaches it. Wait, then send the request again.

**Know what you now depend on.** Customers' tokens are sensitive to a change of operator. Shortly after you switch the operator service account, the access tokens you hold stop billing, as do requests made as the earlier account. The new operator can keep billing linked customers with its own credential, unless you turned off operator-only authentication. With that setting off, only customers' own access tokens can bill.